The Batch API takes 50% off Claude Mythos 5.1 requests, and the discount covers input tokens and output tokens alike. Applied to the base prices of $10 / MTok for input and $50 / MTok for output (MTok stands for one million tokens), it brings the rates to $5 and $25. Claude Mythos 5.1 is open only to organizations verified through Anthropic's verification programs.